**If a skill syncs down from claude.ai into Claude Code, could it take over one of my local commands or execute something on my computer?**

Claude Code 2.1.228 hardened skills synced from claude.ai in three ways. First, they no longer shadow local commands or MCP prompts, so yours are not displaced. Second, their descriptions are sanitized and labeled. Third, on your machine, the body of a synced skill doesn't run `!` commands and doesn't expand `@` files. These restrictions were described specifically for skills that arrive by syncing from claude.ai, and they apply from 2.1.228.